**`getCallHistory` and `getCallElement` compared**

The Zoom plugin, found in the partner-built folder of Anthropic's knowledge-work-plugins GitHub repository, includes a phone example named "Phone API Service Pattern (Migration-Safe)". It defines two exported async JavaScript functions for the Zoom Phone API. They authenticate and fail in the same way, and they differ in what they request and what they return.

| | `getCallHistory` | `getCallElement` |
|---|---|---|
| Arguments | `accessToken, from, to` | `accessToken, callElementId` |
| URL | `https://api.zoom.us/v2/phone/call_history?${qs}` | `https://api.zoom.us/v2/phone/call_element/${callElementId}` |
| Error message | `call_history failed: ${res.status}` | `call_element failed: ${res.status}` |
| Result | Array of normalized objects | Parsed JSON response |

**What they share.** Each function places the OAuth access token in the header `Authorization: Bearer ${accessToken}`. Each one also tests `res.ok` and, if it is false, throws an error containing the HTTP status.

**How the request differs.** The history function passes its inputs in a query string, `qs`, produced by `new URLSearchParams({ from, to }).toString()`. The element function has no query string and puts its identifier directly in the URL path.

**How the result differs.** `getCallElement` ends with `return res.json();`, so the caller gets the parsed body without reshaping. `getCallHistory` converts every row of the response into a three-property object:

```javascript
(row) => ({
  callHistoryUuid: row.call_history_uuid || row.id,
  callId: row.call_id,
  raw: row,
})
```

Here `callHistoryUuid` comes from `row.call_history_uuid`, or from `row.id` when that value is missing. The `callId` property is copied from `row.call_id`, and `raw` holds the original row.